Midway through logging in to his company's Claude service from VS Code, Darnell, a mobile developer, is shown a web address and a long string of characters. His instinct is to click through quickly and get back to his build.

That screen is the identity check in the Claude Code VS Code extension's Claude apps gateway sign-in (Claude Code v2.1.316 or later, once the gateway URL is set on his computer), and it deserves a careful look. Darnell should compare the gateway URL, and any certificate fingerprint displayed, against the values his administrator published.

If either one doesn't match, he clicks **Cancel sign-in** and reports it to the administrator. When both agree, he approves them separately: **Sign in** confirms the URL, and **Yes, trust this gateway** accepts the fingerprint.